Kwame connected a slow data-warehouse tool to his Python agent through an MCP server. Short queries show their answers in his log, but for the longest ones the logged tool result is only a stand-in with no data, and he suspects the server drops them.

The server is not at fault in this case. When the Claude Code CLI moves a long MCP tool call to the background, the tool result for that call holds only a placeholder. The Python Agent SDK delivers the call's real result later in a `TaskNotificationMessage`, the message emitted when a background task completes, fails, or is stopped. Kwame pairs the notification with the original call through `tool_use_id`. Here `pending_calls` is his own dictionary of tool calls, keyed by tool use ID.

```python
if isinstance(message, TaskNotificationMessage):
    call = pending_calls.get(message.tool_use_id)
    print(call, message.status, message.summary)
```